Headers like the ones below are all derived from the JSON-RPC body and the tool's schema when a Model Context Protocol (MCP) client sends `tools/call` over HTTP.

```http
Mcp-Method: tools/call
Mcp-Name: execute_sql
Mcp-Param-Region: us-west1
```

The client reads fields such as `method`, `params.name` and `params.uri` to fill `Mcp-Method` and, where applicable, `Mcp-Name`. It next searches the `inputSchema` for `x-mcp-header` annotations, takes each marked argument, encodes it and adds an `Mcp-Param-{Name}: {Value}` header. Every step is a MUST under the client behavior rules of SEP-2243 (created 2026-02-04, Final, a historical record for the Streamable HTTP transport).